A platform may serve private people, companies, non-profit organizations and government bodies through the Claude API, and it can state which one a given user profile stands for. The four available labels are `individual`, `business`, `non_profit` and `government`. The label is set in `entity_type`, an optional field of the `external_user_details` object sent to `POST /v1/user_profiles`.

```json
{ "external_user_details": { "entity_type": "non_profit" } }
```